**A possible 400 versus a certain 400 after editing history**

A request that resends a thinking block after the tool list, system prompt or a previous message was edited may or may not be rejected by default on some models. That uncertainty covers Claude Opus 5.5, Claude Fable 5.1, and Claude Mythos 5.1 on platforms other than the Claude API, Vertex and Foundry. A developer who wants the "bound to a different conversation" 400 every time such a request fails the history-editing check can set one field, under beta `thinking-binding-controls-2026-08-01`:

```
thinking.block_binding.prefix_mismatch_behavior: "error"
```

Leaving that field out keeps the 400 possible but not guaranteed.